**Why a subagent's text does not appear live**

Suppose a dashboard reads a multiagent Claude Managed Agents (beta) session with event deltas enabled, sees the primary thread's words arrive piece by piece, yet shows no fragments from a subagent. This is expected behavior. Preview events stay on the thread that a connection reads, and a child thread's `event_start` and `event_delta` events are not copied to session level. The fix is another connection, opted in with `event_deltas[]`, to the subagent's session thread stream at `GET /v1/sessions/{session_id}/threads/{thread_id}/stream`.